Getting an external service into Claude Code by way of a claude.ai account takes two setup steps, both done on claude.ai: add the Model Context Protocol (MCP) server, then complete any sign-in steps it asks for. Organizations on a Team or Enterprise plan can have an Owner add servers on the organization's behalf. A server added this way is called a connector, it reaches Claude Code when a claude.ai subscription login is active, and the address for adding one is claude.ai/customize/connectors.